**Q: I figured that with limited networking, the MCP servers configured on my agent would be reachable automatically. I never set anything about MCP when I created the environment. Am I right?**

That access is off unless you turn it on. With the Claude API's beta Create Environment endpoint (`POST /v1/environments`), a `limited` networking config that omits `allow_mcp_servers` gets the default, `false`, and the returned environment shows it explicitly in `config.networking`:

```json
"networking": {
  "allow_mcp_servers": false,
  "allow_package_managers": true,
  "allowed_hosts": ["api.example.com"],
  "type": "limited"
}
```

The flag permits outbound access to MCP (Model Context Protocol) server endpoints configured on the agent, beyond the domains listed in `allowed_hosts`. To grant that access, include `"allow_mcp_servers": true` in the `networking` object of your request.